Forty turns into drafting a grant application, a nonprofit's writing assistant discovers the funder's submission portal and needs a tool for it. Today the developer edits `tools`, and the prompt cache for the whole conversation is lost, since `tools` comes first in the cached prefix.

Claude Platform's Messages API avoids this when the tool arrives in an appended `role: "system"` message, as a `tool_addition` block whose `tool` is a `tool_definition` carrying the complete definition. The `tools` array and all earlier messages go out exactly as before, so the cache still hits and only the new message is processed as new input.

There is one exception. If `tools` has no non-deferred tool, the first tool defined this way costs one full cache miss.

The feature is in beta, needs the `inline-tools-2026-09-15` header, and works on models with mid-conversation system messages, including `claude-opus-5-6`.